**Why a running session kept its old cap**

If you lower the cap on a deployment and a session already in progress still shows the earlier limit, nothing has gone wrong. In the Claude Managed Agents beta, a session receives a copy of the cap when the deployment starts it, and later edits to the deployment apply only to sessions launched afterward. The same copying explains why the limit works per run instead of as a running total across all of the deployment's sessions. This per-session setting is the deployment's `budget`.